Switching a Claude API request's code execution tool from `code_execution_20260120` to `code_execution_20260521`, or back, requires no edits to the caller lists on your other tools. The version declared in the request need not match the version a tool names, because `allowed_callers` accepts both strings and treats them as interchangeable. A tool carrying the line below remains callable from sandbox code when the request uses `code_execution_20260521`:

```json
"allowed_callers": ["code_execution_20260120"]
```